**I heard Commure had one engineer run a whole multi-ticket project with Claude subagents at once. True?**

Yes, according to Tanay Tandon, Commure's CEO and founder, quoted in Anthropic's August 20, 2026 "The Claude Code guide for startups." He said one engineer "ran a ~13-ticket initiative with Claude subagents in parallel, each owning a ticket and its PR." Every subagent, in other words, had its own ticket and its own pull request. Tandon described the wider working pattern too: Commure engineers orchestrate fleets of agents, ship fixes to production data problems on the same day the problems are found, and keep multiple PRs in flight simultaneously.